Commits and comment replies can arrive on a GitHub pull request with no request for permission beforehand when PR Steward is watching it. The agent doesn't ask before it pushes or answers a comment. To tell whether a pull request is being watched, look at its labels: a watched one has `claude-pr-steward-watching`. PR Steward, which works on failing checks, conflicts, and review feedback, is a public beta feature for Claude Team and Enterprise organizations.